**What is Laravel Boost? I saw it in the Claude marketplace.**

Laravel Boost is a development toolkit for Laravel applications, and it takes the form of an MCP server, meaning a server process that Claude connects to in order to work with an outside system. In this case the outside system is your Laravel project. The Claude marketplace lists it as a plugin and describes its purpose as providing intelligent assistance for Laravel applications. The areas that the listing names are Artisan commands, Eloquent queries, routing, migrations, and framework-specific code generation. It is therefore a tool built around one framework, intended for developers who want Claude's help while they work on a Laravel codebase.